**How `max_content_tokens` and `user_location` resolve across agents**

*Q: Domain lists get merged in multiagent Managed Agents sessions. Does the smallest `max_content_tokens` win in the same way?*

No. In Claude Managed Agents, two web tool settings are not combined: `max_content_tokens`, the `web_fetch` cap on fetched text entering context, and `user_location`, the approximate location for `web_search`. They follow a fallback order. The agent's own value applies first, then the value of its caller, then the coordinator's.

So a roster agent that sets `max_content_tokens` to 50000 uses 50000, even when the coordinator has a lower number. A roster agent that sets none takes its caller's value, or else the coordinator's. Roster entries written as `{"type": "self"}` follow the coordinator.